**We plan to run Claude's browser on a box inside the office network. Anything to lock down network-wise?**

Yes. The browser use tool (`browser_toolset_20260801`) drives a browser in your environment, not Anthropic's, so the sites it visits see your executor's network identity. The executor is your code that performs each call.

Restrict reachable hosts to a domain allowlist and enforce that list at the network layer, then re-check it in your `navigate` handler after redirects. Block loopback, link-local, and private address ranges unless the task needs them. The browser and executor should also sit in a dedicated container or virtual machine that has no access to internal networks, which argues against an ordinary office machine.